**Architecture decision record: slimming the prefix of a Claude API warranty assistant**

*Context.* Every request from our warranty assistant carries a long service manual in `system` and a large set of schemas in `tools`. We considered progressive disclosure, meaning that the model loads material on demand instead of receiving it all up front.

*Decision 1: the manual stays inline until an eval says otherwise.* Putting it behind a retrieval tool would shorten the prefix, but the model may then spend discovery turns fetching text it used to read directly. On the workload in Anthropic's cookbook, a tool-wrapped manual only matched the cost of the configuration with explicit cache breakpoints, and accuracy fell. We compare cost per completed task and accuracy on our own eval before moving anything.

*Decision 2: rarely used tools are declared at the start with `defer_loading`.* With tool search, their definitions load only when needed, and this form stays valid as a conversation continues. We rejected rewriting `tools` or `system` partway through a conversation. That restarts the prompt cache, and on models that run the preserved-thinking check (a comparison of the conversation as sent) it also invalidates thinking blocks in the history.

*Decision 3: the change applies to new conversations only.* Our harness can keep open conversations on the `system` and `tools` they began with, so it will.

*Consequences.* Two prompt configurations run side by side until older conversations end. A harness that could not separate them would have to report what each in-flight conversation pays at deployment: a restarted cache and, on models with the check, invalid thinking blocks.